**Keeping command review while the Claude Code sandbox is on**

Some developers want Claude's shell commands sandboxed but still want to review them. For that, Claude Code has a sandbox mode in which approval prompts follow the permission rules and permission mode you have set. Its label in `/sandbox` is "Sandbox commands, with regular permissions". Of the two Bash sandboxing modes, this is the default; the other, auto-allow, approves most sandboxed commands for you.